"AmazonBedrockFullAccess" is the policy to attach to the service role of a Claude Customer Support Agent quickstart deployed on AWS Amplify, if a new service role was created during deployment. Once the app is deployed, go to the deployments page, select the new deployment, click "App settings" and copy the Service role ARN. Then find that role in the IAM (Identity and Access Management) console and attach the policy. This gives the Amplify app the permissions it needs to interact with Amazon Bedrock.